**Finding the right privacy answer for your plan**

Hana teaches piano and pays for Claude Pro herself. After she began speaking her lesson-planning requests into Claude on her phone, she searched for what happens to her voice and landed on an explanation that mentioned Claude for Work. She isn't sure it applies to her.

The feature she uses is dictation on the Claude mobile apps, which converts speech into a text prompt. Anthropic's Privacy Center covers the personal data collected by dictation in separate articles by product type. One article addresses commercial products, such as Claude for Work and the Anthropic API. Another addresses consumer products: Claude Free, Pro, Max, and Claude Code when used with those accounts. Because Hana is on Claude Pro, she should read the consumer article. The article she found describes commercial products and links to the consumer one.